To ask `claude-opus-5-6` a question over plain HTTP with only cURL and an API key stored in `ANTHROPIC_API_KEY`, put the question in a user message, declare the body as JSON, pass the key in `x-api-key` and state the version `2026-10-21` in `anthropic-version`. The endpoint that receives this `POST` is the Claude Messages API.

```bash
curl https://api.anthropic.com/v1/messages \
  -H "x-api-key: $ANTHROPIC_API_KEY" \
  -H "anthropic-version: 2026-10-21" \
  -H "content-type: application/json" \
  -d '{"model": "claude-opus-5-6", "max_tokens": 1000, "messages": [{"role": "user", "content": "Explain how a heat pump works."}]}'
```